**TaskCreate or TodoWrite: which one will I actually see?**

*My older handler listens for `TodoWrite`, but my Claude Agent SDK stream shows `TaskCreate` and `TaskUpdate`. Do both sets show up together, or is there a switch?*

It's one or the other. In any session where the task-tracking tools are available, Claude Code supplies the four Task tools: `TaskCreate`, `TaskGet`, `TaskUpdate` and `TaskList`. Setting `CLAUDE_CODE_ENABLE_TASKS=0` makes it supply `TodoWrite` in their place, so that variable is what your handler needs if it should keep seeing `TodoWrite`. The switch only picks the form. The tools must be available in the first place, which is the default on Claude Opus 4.7, Claude Sonnet 4.6, Claude Haiku 4.5 and earlier models and requires opting in on every other model.